Roughly a third of the cost of a case: that is how much one small change in behavior added when the spending of a Claude-powered app was broken into its parts. In the same decomposition, longer prompt text that triggered nothing was nearly free when cached. The costly item was one extra tool round. Developers should treat the proportion as a guide to scale and measure it again on their own eval.